Before launch, the maker of a chess-lesson app wants proof that Claude's reasoning about the latest position outlives a summary of earlier moves. A four-step test against the Claude API's compaction beta gives it.

1. Hold a short conversation with thinking on.
2. Compact the older turns, leaving out at least one turn that contains a thinking block. That is the kept turn.
3. Send the compaction block first, the kept turn second and a new `user` message third, with `thinking.block_binding.prefix_mismatch_behavior` set to `"error"`.
4. Read the result: a 200 with empty `input_transformations` passes, and a 400 about a block bound to a different conversation fails.

The betas are `compact-2026-09-04` and `thinking-binding-controls-2026-08-01`. Every step must use a model that runs the prefix check, which compares thinking with the conversation that produced it; Claude Fable 5.1 is one. A model that can't read a thinking block drops it with no error.